The format checklist in the earnings-analysis skill's best-practices.md (earnings-reviewer plugin, Anthropic's anthropics/financial-services repository) fixes the length of an earnings update report at 8-12 pages, "not shorter, not longer". Page 1 uses an earnings summary format and carries "EARNINGS UPDATE" in the title, not "Initiating Coverage". The title is also meant to be event-driven, with "Strong Q3 Results..." given as the example.